A film production company wants to refuse uploads whose names end in `_final` before the extension, along with anything very large. The developer's filter misses long names and crashes on a size comparison.

The filter handles file frames from Inference hooks (Claude Enterprise only). These requests ask an AI security server to allow or deny an upload; file checks are in beta and need **Check files** on. Three fields of the `file` object call for care:

* `file_name` is the caller's name or one the upload route set. Long names can be cut, usually keeping the extension, so the `_final` suffix is unreliable.
* `media_type` is best effort. It is read from the bytes where possible, otherwise taken from the caller's claim, and is `application/octet-stream` when neither gives a type.
* `size_bytes` is an integer or `null`. It can be caller-reported, and is `null` when Anthropic doesn't know the size at send time, so he must handle that case.